An astronomy club's Q&A bot had been tried on exactly four questions, all typed by its author, who also kept flipping between browser windows to judge whether a shorter prompt answered better than a longer one. He needed more sample inputs and a fairer way to look at results.

Two features that reached the Developer Console on July 9, 2024 addressed both needs. The first automatically generated test cases for a prompt using Claude, which replaced inventing stargazing questions by hand. The second was output comparison mode, which placed the outputs from different prompts side by side.

Used together in the Developer Console, they gave him a simple routine: have Claude generate test cases for the bot's prompt, then view the short prompt's output beside the long prompt's output in output comparison mode.